**Decision guide: what a privacy triage may read and where it may go**

The use-case-triage skill, part of the privacy-legal plugin in Anthropic's anthropics/claude-for-legal repository, quickly decides whether a processing activity can proceed, needs a privacy impact assessment (PIA), or needs a mandatory GDPR data protection impact assessment (DPIA). It also flags privacy policy conflicts and routes to the next step. Its instructions to Claude control both the files it draws on and the audience for its output.

**Are matter workspaces enabled?**
- If `Enabled` is `✗` under `## Matter workspaces` in the practice-level CLAUDE.md, which is the default for in-house users, practice-level context is used.
- If they are enabled and no matter is active, the user is asked to run `/privacy-legal:matter-workspace switch <slug>` or to say `practice-level`.
- If a matter is active, its `matter.md` is loaded and outputs are written to its folder. Other matters' files stay unread unless `Cross-matter context` is `on`.

**Has the user named a destination?**
Before any output is produced, Claude is to check where it is going and ask whether a named destination lies inside the privilege circle, the set of recipients for whom legal protection holds. According to the skill, these destinations waive the protection:
- public channels
- company-wide lists
- a counterparty or opposing counsel
- vendors
- clients, in the case of work product

**Does the destination look outside the circle?**
Claude is to flag the problem and offer (a) a privileged version for legal only, (b) a sanitized version for the broader channel, or (c) both. It is told not to add a privileged header silently and then help paste the text somewhere that header will not protect it.